**Q: I moved a group to the top of Pooled budget priority in Claude Enterprise, expecting people who are in several groups to get that group's per-person limit. Doesn't the priority order control that too?**

No, these are two separate settings. Pooled group budgets are shared monthly amounts for groups, in beta on Claude Enterprise plans, and Pooled budget priority only decides the order in which those pools pay for a user who belongs to several groups.

It doesn't determine the member monthly limit, which is the cap on an individual's spend. To choose which group's member monthly limit applies to a user in more than one group, use the Member limit from groups setting under Spending defaults.